As an agent-led rewrite wraps up, a CTO asks what the company keeps besides the new code, knowing another old system is next in line. Anthropic's article "How to prepare for AI-driven code modernization projects" (September 2026, by Jonah Ezekiel and Lexie Tonelli) counts the modernized codebase as only one output and names four more. One is the Claude Code workflow that produced the code. Another is a written certificate stating what counts as a correct change. A third is a promotion policy, the tiered review path to production, that the organization's change-management process has already accepted. The last is an evidence trail for every change that landed. The authors recommend codifying this playbook as a reusable asset, so the pattern is already in place for the next upgrade or rewrite.